**Keep the full history if threads might be refused**

An app that talks to Claude through message threads needs the complete conversation at hand to claim a credit after a refusal. Continuing the existing thread doesn't redeem anything. The retry goes out as a thread-creating request or a threadless one, carrying every message plus the `system` and `tools` in effect. It gets one chance, and a timeout or similar failure may spend that chance silently, after which a 400 error or `expired` follows. The thing being spent is the single-use fallback credit token (beta) that thread refusals return.